# Decision guide: how contracts get read in Contract Reasoning

The Contract Reasoning skill of Anthropic's experimental Claude for Healthcare plugin reads a contract corpus in a pass called the sweep. Four questions decide how that reading happens.

**Does the corpus contain amendments?** An amendment family is a base contract together with its chain of amendments, in which later terms can supersede earlier ones. The script `sweep.mjs` runs one extraction per document, but its `--groups` option switches to one extraction per amendment family. Supersession is then resolved where the chain is visible.

**Does the surface have a `claude` CLI?** If it does, `sweep.mjs` performs the direct sweep, and the reader agent defined in `agents/documents-reader-mcp.md` rescues the documents left unfinished. If it doesn't, that reader agent carries out the whole sweep.

**Which transport reaches the local documents server?** The entry point `src/index.mjs` speaks MCP over stdio when invoked bare, and it can also run a single tool call as a CLI. For the CLI transport, `documents-reader-cli.md` fills the same reader role. It works through Bash instead of MCP tools and has no ToolSearch. The skill's README calls this the weaker path and says to prefer MCP when you have it.

**On the CLI, does the call carry document text?** There are two forms:

```
src/index.mjs <tool> '<json>'
src/index.mjs <tool> -
```

The first takes its JSON as a quoted argument. The second reads the JSON from stdin through a heredoc, which spares document text from shell escaping.